Six months into rebuilding a school's scheduling system, Leila finds herself explaining the same design choices and her coding preferences at the start of each new conversation with Claude Code. She wants that background to carry over.

Memory MCP addresses this. It is an MCP (Model Context Protocol) server, and the MCP reference of the claude-automation-recommender skill, part of the claude-code-setup plugin, lists it as best for persistent memory across sessions. The reference recommends it for long-running projects (to remember context), for user preferences (to store settings) and for learning patterns (to build knowledge). It states the value as: "Claude remembers project context, decisions, and patterns across conversations."

Leila's rebuild is a long-running project and her preferences are settings worth storing, so two of the three listed cases apply to her directly.